**Giving an MCP server to one organization or group**

Suppose an administrator wants only one organization in Claude for Government to use a ticketing tool's Model Context Protocol (MCP) server. The way to do that is to add it while editing that organization's settings. Editing the tenant's settings would send it to the whole tenant, and editing a directory group's settings would aim it at that group's members. This is how a connector gets its audience. Whichever level is used, the connector goes only to the selected products, under the tool policy that was set for it.